A project manager has a link to last week's Zoom brainstorming board and cannot tell which piece of it identifies the board: the string of letters in the middle or the long number at the end. The link looks like this:

```text
https://us05whiteboard.zoom.us/wb/db/6iktP8hJT3e5qaCuwFuAGg/p/180968285929472
```

The Whiteboard MCP reference in the Zoom plugin for Claude, a partner-built plugin in the anthropics/knowledge-work-plugins repository, settles the question. The `whiteboard_id` that Zoom Whiteboard MCP uses matches the URL segment after `/wb/db/`. For the link above, the correct `whiteboard_id` is `6iktP8hJT3e5qaCuwFuAGg`. The numeric segment after `/p/`, here `180968285929472`, is not the Whiteboard MCP identifier. She copies the text between `/wb/db/` and `/p/` and leaves the number out.